The Attention connector for Claude provides ten tools, named in its Claude marketplace listing in this order:

```
search_calls
get_call_details
ask_attention
create_snippet
get_org_overview
get_scorecards
list_teams
get_team
get_team_members
list_reps
```

Attention is a connector for searching, analyzing and acting on sales conversations from Claude. Five of its tool names begin with `get_`, two begin with `list_`, and the remaining three are `search_calls`, `ask_attention` and `create_snippet`.